**Q: Can I break down skill usage the same ways I break down plugin usage in the Claude Analytics API?**

Yes, the two accept the same three dimensions. In the Claude organization Analytics API, `AnalyticsPluginGroupBy` is a dimension to group plugin activity by, and `AnalyticsSkillGroupBy` is a dimension to group skill activity by. Their definitions match:

```
AnalyticsPluginGroupBy = "product" or "rbac_group_id" or "user_id"
AnalyticsSkillGroupBy = "product" or "rbac_group_id" or "user_id"
```

Both plugin activity and skill activity can therefore be grouped by product with `"product"`, by group with `"rbac_group_id"`, or by user with `"user_id"`.